Jonas is writing a Go integration test that should create a resource in his organization's Claude setup, confirm that it shows up in a listing, and remove it during teardown. He cannot find a method for the last step.

The resource is a ClaudeTag bundle, managed in the Anthropic Go SDK by the beta service `client.Beta.Organization.ClaudeTag.Bundles`. That service has `New`, `Get`, `Update` and `List`, and it has no `Delete`. The first two steps of the test look like this:

```go
bundles := client.Beta.Organization.ClaudeTag.Bundles

var params anthropic.BetaOrganizationClaudeTagBundleNewParams
// fill params before calling
bundle, err := bundles.New(ctx, params)

page, err := bundles.List(ctx, anthropic.BetaOrganizationClaudeTagBundleListParams{})
```

`New` sends POST /v1/organizations/claude_tag/bundles and returns `*anthropic.BetaClaudeTagBundle`. `List` sends GET to the same path and returns `*pagination.PageCursor[anthropic.BetaClaudeTagBundle]`. Since teardown cannot call `Bundles.Delete`, Jonas may prefer to create one test bundle and reuse it.